Deleting the install's Application, or deleting the resources listed in its manifests, finishes the removal of an old beta MCP tunnel install in Claude Enterprise when `helm uninstall` is left out. Either deletion happens only after these commands have cleared the pods (default install name shown):

```bash
kubectl -n mcp-tunnel scale deployment/mcp-tunnel --replicas=0
kubectl -n mcp-tunnel wait --for=delete pod --timeout=330s \
  -l app.kubernetes.io/instance=mcp-tunnel,app.kubernetes.io/component=gateway
```

The Application route belongs to Argo CD, where automated sync must be switched off before scaling down. The manifest route belongs to `kubectl apply`.